**Our users send photos with captions in several languages. Which Claude models can handle that?**

Any of the four current ones. Claude Fable 5.2, Claude Opus 5.6, Claude Sonnet 5.6 and Claude Haiku 5.5 all accept text and image input, and all of them are multilingual. Each also supports tool use, should your app need Claude to call tools. What they produce is text output, so a photo with a caption goes in and a written response comes back. Since these capabilities are shared across the current lineup, photos and mixed languages don't narrow your choice; you can decide among the four models on other grounds, such as speed, capability or price.